`email-best-practices`, a skill in the Resend plugin for Claude, is meant for building email features and for handling delivery problems such as emails going to spam or high bounce rates. Its description also lists setting up email authentication with SPF, DKIM and DMARC, implementing email capture, and ensuring compliance with CAN-SPAM, GDPR and CASL.